# Worked example: giving members the organization's own connector in Claude for Government

Dana owns an organization in Claude for Government. Her tenant has added a connector that, for this example, is named "Project Wiki," and her organization inherits it. She wants her members to use a connector that her organization adds instead.

**Finding the page.** Dana opens the organization view of the admin portal and chooses **Settings > Config**. That route leads to the Config page for the organization level.

**Comparing notes with the tenant.** Before she acts, she talks with Luis, a tenant administrator. They have no trouble following each other, because the Config page works the same way at the tenant and organization levels, and each level presents the same list of settings.

**Choosing the name.** The rule that matters here depends on names. If an organization owner adds a connector with the same name as one inherited from the tenant, the organization's connector takes priority for that organization's members. Dana therefore names hers "Project Wiki," matching the inherited connector.

**Result.** For members of Dana's organization, her "Project Wiki" connector now takes priority over the tenant's connector of that name.

**The plugin case.** Later, Dana wants the same outcome for a plugin inherited from the tenant. The rule covers plugins as well as connectors: a plugin that she adds under the inherited plugin's name takes priority over it for her members.